Over a long weekend, nobody watches the listing-cleanup agent at a secondhand bicycle marketplace. Its developer has sketched a cron job that would count bad sessions and kill the agent after too many.

A self-hosted Claude Managed Agents server can do this through automatic pause, part of risk detection, the feature in which Claude reviews sessions daily. With automatic pause turned on, the server pauses an agent when a check finds three or more high-risk sessions in 24 hours. The agent stays paused until an administrator resumes it, so someone with that role must act before work continues. If the developer sees a flagged agent below that threshold and wants it stopped, she can pause it herself. A pause stops the agent's running sessions, so she should read findings for her agents before enabling the automatic option.